A company runs a writing assistant that thousands of small businesses use, all through one Claude API organization. The engineering lead has a worry: if one business sends abusive content, Anthropic sees a single stream of traffic, and everyone else could be cut off along with the offender.

User profiles on Claude Platform address this. A user profile represents one end customer and lets Anthropic separate that customer's API traffic from the company's own usage and from the traffic of its other end customers. A safety enforcement action, such as a restriction or a ban, can then land on that one user profile instead of the whole organization.

The company creates a profile per business with `POST /v1/user_profiles` and sends the returned ID on that business's requests. Creating or using a profile doesn't require giving Anthropic identifying information about the business.